# Walkthrough: obstacles on a first Helm install of an MCP tunnel

Suppose you are deploying a Claude Enterprise MCP tunnel with Helm for the first time, under the name `mcp-tunnel`, with your own certificate authority (CA). Three messages could interrupt you.

**Helm reports `chart reference digest mismatch`.** The error prints the registry's digest. Leave it out of your command, because it can belong to a replaced chart. Compare your chart version and digest with your records or the MCP tunnel releases page. If both turn out correct, contact your Anthropic account team. An urgent change can go ahead meanwhile if you remove `:<chart-version>` from the chart address and keep the digest that you verified.

**Setup refuses the CA.** Read the setup log:

```bash
kubectl -n mcp-tunnel logs job/mcp-tunnel-setup
```

After `the CA that you supply is not usable`, the message states which requirement failed. Should it take a new CA, have an Owner revoke the refused one first, provided that no install uses it, because the tunnel holds only two. Since this is a first install, repeat **Your own CA** in the Helm certificate setup with the new CA.

**The proxy warns `connection from a non-loopback address`.** Proxy errors go to the proxy's log, and a new pod writes its startup errors in the `check` container. On Helm, this particular warning means that something besides the pod's tunnel client connected to the proxy. Confirm this value in `values.yaml`:

```yaml
networkPolicy:
  ingress:
    enabled: true
```

Also confirm that your cluster's network plugin enforces NetworkPolicy. An edited setting still has to be applied, so finish by applying the change.